**Hi, first time here. Can I arrange the files in my claude-tag-plugins plugin however I like, or is there a set structure?**

The structure is fixed. Every plugin in anthropics/claude-tag-plugins sits in a directory named for its service, `<service>/`, and must match this layout exactly:

```
<service>/
├── .claude-plugin/plugin.json        # Manifest (name, description, version)
└── skills/<service>-api/
    ├── SKILL.md                      # Connection guide and core operations
    ├── references/                   # Full endpoint catalogs, read on demand
    └── scripts/                      # Executable helpers (where present)
```

The manifest, `.claude-plugin/plugin.json`, records the plugin's name, description and version. Inside `skills/<service>-api/`, `SKILL.md` carries the connection guide and core operations, `references/` holds the full endpoint catalogs that are read on demand, and `scripts/` contains executable helpers in plugins that have them.